Fixing a data entry error is an example of handling a quality control (QC) issue, whereas correcting a procedure that fails to comply with the protocol is an example of handling a quality assurance (QA) issue. Responsibility for both should be assigned in the quality management SOPs (standard operating procedures) of every trial site. The distinction and the instruction are found in Section 10.1.8 of the NIH/FDA protocol template used by the clinical-trial-protocol skill in the anthropics/healthcare GitHub repository.